**Q: I'm a first-year undergrad and pretty new to all this. I'd like to get good at using AI for my studies, and maybe for figuring out jobs later, and I want to do it the right way. Anything for people like me?**

Take AI Fluency for students on Claude Academy. The course helps students build AI fluency skills for three purposes: learning, career planning, and academic success. Your studies and your job questions are therefore both within its scope. It approaches these goals through responsible AI collaboration, which speaks to your wish to do it the right way. The course is one of the three "Start here" picks in Claude Academy's Claude for higher education collection.